**Glossary: terms around streaming on Claude Platform**

**Message streaming.** Incremental delivery of a Messages API response over server-sent events (SSE), turned on with `"stream": true`. No Claude model lacks it. Supported platforms are Microsoft Foundry, Claude Platform on AWS, Amazon Bedrock, the Claude API, and both variants of Claude Models on Google Cloud (Google managed and Anthropic managed).

**`bedrock-runtime`.** An Amazon Bedrock endpoint on which streaming is available for all models. Unlike the general description above, this endpoint does not stream plain server-sent events.

**`thinking_delta` and `signature_delta`.** The two event types that carry Claude's thinking output during a stream. A client that handles streamed thinking should expect both.

**Fine-grained tool streaming.** A feature for latency-sensitive tool use. The server streams a tool's input JSON without buffering it first, so the input reaches the client with less delay.

**Resumable Messages (beta).** A Messages API feature that a request can enable. Once enabled, it brings dedicated recovery steps for exactly two cases: a stream that reaches `max_tokens` or the server timeout, and a stream that fails on a request that sent a resumption token.

**Batch processing.** The asynchronous way to run large volumes of requests. It suits work where nobody is waiting on a real-time response, such as summarizing a large backlog of product reviews, whereas streaming suits output that is consumed while it is being generated.